Before a mix-up was spotted, a laundry service had extended its pickup-routing tools from one Linux machine to a second, and both were signed in under the billing team's connection. Both are corrected now. The developer's note to the administrator lists only the first machine's token.

The note is too short. On a Claude Enterprise MCP tunnel deployed with Docker Compose, the second machine is an added host. After a tunnel domain or ID correction, token revocation on the wrong tunnel (billing's) covers the tokens that the install used there and the tokens that its added hosts used there.

One exception limits the list: any token that one of the billing tunnel's installs still uses is kept. An Owner (Owner or Primary Owner) revokes the remaining tokens on the billing tunnel's page, opened from **Organization settings > Tunnels** in claude.ai.